# Handover conversation: one customer on hold, then several

Two engineers run a Go service built on Anthropic's refresh sample for Linked billing, part of the Claude Platform OAuth beta.

**Ines:** `refreshConnection()` has returned `RefreshOnHoldError` for one customer all night. Is it failing in a new way each time?

**Tomas:** Not necessarily. Once a refresh token must not be sent again, the function fails on every later call for that customer. The stored record keeps `OnHold` and `HoldReason`. This one says `invalid_grant`.

**Ines:** Then I'll unlink them and send a new link request.

**Tomas:** Hold off. `invalid_grant` doesn't say why, and two causes come first. Did everyone fail together? That would point at us, an archived workspace for instance.

**Ines:** Only this customer.

**Tomas:** Then their organization may be suspended. Anthropic support can tell us, or our account team. If so, we leave the link alone and keep the refresh token, because it works again when the suspension is over.

**Ines:** And if they aren't suspended?

**Tomas:** The token expired or was already used, the connection ended, or its workspace was archived. We link them again.

**Ines:** A second customer just went on hold, after a timeout.

**Tomas:** That is a different problem. A timeout, a `5xx` or a lost connection can mean a fault at `auth.claude.com`, and it can cost us more connections. Pause the other customers' refreshes and try exactly one.

**Ines:** What counts as a pass?

**Tomas:** New tokens, and nothing else. If the test gets `invalid_grant`, pick another customer. After any other result, the rest stay paused.

**Ines:** One last case: the error arrives with `NewTokens` set.

**Tomas:** The refresh succeeded and only our write to the secret store failed. Store those tokens.